"Features of Claude" is a module in the Claude Academy course "Claude with Amazon Bedrock". Its six lessons are Extended thinking, Image support, PDF support, Citations, Prompt caching and Rules of prompt caching. The module ends with "Quiz on features of Claude", a 3-minute quiz that is number 6 of the course's 8 quizzes. The next lesson after it is Introducing MCP.